Code linting is "an excellent form of rules-based feedback," according to Anthropic's September 29, 2025 article on the Claude Agent SDK, which adds that more in-depth feedback is better. As an instance, Anthropic says it is usually better to generate TypeScript and lint it than to generate pure JavaScript, because doing so provides multiple additional layers of feedback.